**Getting a long job's output into a lasting place**

When Claude in Slack takes on work that runs for a long time, the result should land in a durable location while the job is still under way. A file can go into the thread. Code can go to a pushed branch or into a draft pull request that Claude opens as the work proceeds. In Claude Tag, you request this by making durable delivery one part of the task's definition of done, the condition that says when the task is complete.